**Scope of token counting when `advisor_20260301` is present**

Token counting (`POST /v1/messages/count_tokens`) on the Claude API reports a limited figure for a request that includes the beta advisor tool: the input tokens of the executor model's first iteration only. Tokens consumed by the advisor model, which runs as a separate sub-inference, are not part of that number. To approximate them, count the same messages again with `model` set to the advisor model, such as `claude-opus-5-6`. The result is a rough estimate.